**Typed versus printed numbers**

A table that says 155 units against a dollar figure computed from 62 "has been typed, not printed." To prevent that mismatch, each part's scrap count must be the very number used to calculate its dollars. The method is to print every quantity in the priced-losses table from the block of computed figures instead of retyping it from recollection. This requirement sits in the loss-pricing step of `daily-production-report`, the skill in the Claude for Manufacturing plugin that writes the morning production report.